**Between classes, a part-time job and assignment briefs I only half understand, planning is my weak spot. Can an AI study partner help with that too?**

Yes. Claude Academy's AI Fluency for Students course suggests two planning instructions for Claude or another AI learning partner. For general planning, use "Gather information from me about my various commitments so I can effectively plan out coursework and other activities I need to complete/attend". For a specific assignment, use "Help me test my understanding of this assignment brief so I am sure I understand what is expected of me". In the first case the AI collects details from you so that you can make the plan. In the second it tests how well you have understood the brief.